**Claude calls my tool at the wrong time: what should I fix first?**

When a supported model like claude-sonnet-5-6 skips a tool it should have used, or fills it in badly, start with how much you told it about the tool. Claude determines when and how to use a tool better the more context it has. In the Claude API that context goes in the definition's `description`, by far the most important factor in tool performance. A one-line summary falls short: aim for no fewer than 3–4 sentences, and go beyond that if the tool is complex.